The Moda plugin for Claude, a design plugin in the Claude marketplace, includes four brand tools among the tools it lists:

```
brand_create
brand_list
brand_show
brand_update
```

Each name starts with the prefix `brand_`. Brands have a place in Moda's setup as well, since its listing tells users to connect Moda and add their brand before creating designs.